A session budget is what bounds spending when a client resumes turns without a person involved in self-hosted Claude Managed Agents. A turn that ends with `tool_use_limit_reached_error` continues after a `user.message`, and a client can be written to send one each time the error appears. Set the budget on any session that such a client handles, since a session with none can spend an unlimited amount. The budget's amount is expressed in cents, so `"500"` means $5.